Marta, a solo advisor, asks for a review of the Okafor family's portfolio, and the only system she has linked is the firm that holds their accounts. She wonders how it can produce a family-wide picture when it has never heard of "the Okafors" as a group.

The portfolio-rebalance-review skill in Anthropic's Claude for Financial Advisors plugin addresses this directly. It treats a custodian as a system that knows accounts and their owners but not households. Claude is therefore told to find the household's accounts before pulling anything else, following the plugin's rule file `partials/rules/account-only-systems.md`.

Two labeling duties follow. Claude shows the as-of date for each figure, and beside each household total it says that the total covers the custodian's accounts only. If the Okafors hold money elsewhere, Marta can see that the custodian's total is partial.